Client Snapshot and Relationship Signals are the first two numbered sections of the prep doc that the `/pre-meeting` skill writes in Anthropic's Claude for Financial Advisors plugin. Client Snapshot gives the household, AUM (assets under management), tenure and risk profile. When no connected system returned tenure, last review date or risk profile, that row reads "— pending [connector]", and the skill forbids inferring a figure or profile from the holdings. Relationship Signals gathers client concerns and sentiment, life events, upcoming personal dates and proactive talking points, citing where each signal came from.